Dele maintains a script that summarizes test failures by calling `claude -p`, using his company sign-in. He wonders whether the company's rules apply to scripted runs, and why one run ended with an error right at launch during a network outage.

Both answers come from the Claude apps gateway, the service his organization uses for sign-in, inference routing and managed policies. Every Claude Code session that uses a gateway sign-in receives the gateway's policies. That includes interactive terminal sessions, non-interactive `claude -p` runs and Agent SDK sessions, so his script runs under the policies just as his terminal work does.

The failed run follows from a second rule: if the gateway is unreachable at startup, signed-in sessions exit with an error. When a scripted run fails that way, Dele checks whether the machine can reach the gateway before he debugs the script.